The Zoom plugin's Smart Embed Event Contract, part of the phone skill of that partner-built Claude plugin, names 12 core event types that Zoom Smart Embed emits. Seven concern calls. The other five are these:

```
zp-sms-log-event
zp-save-log-event
zp-notes-save-event
zp-contact-search-event
zp-contact-match-event
```

Their names point to SMS logging, log saving, note saving, contact search and contact matching.